**Workspace ID settings for Helm and Compose**

The workspace ID is a deploy-time value for an MCP tunnel that uses programmatic access and sits in a workspace other than the organization's default. Its setting name depends on the deploy method:

| Deploy method | Setting |
| --- | --- |
| Helm | `api.wif.workspaceId` |
| Docker Compose | `ANTHROPIC_WORKSPACE_ID` |

Passing the ID is half of the work. The federation rule's service account must also be added to that workspace, because the Tunnels API authorizes against the service account's workspace memberships. MCP tunnels are in research preview on Claude Platform.